**Q: Our error handlers and event hooks read HTTP objects that the `anthropic` Python SDK hands back. What are those objects in 1.x, and did their attributes change?**

They are now `httpx2` types, and their attributes are identical to the old `httpx` ones. SDK 1.x moved its HTTP layer to `httpx2`, the API-compatible fork of `httpx`, and that shows up in these places:

- `APIStatusError.response`
- `APIConnectionError.request`
- `.http_response`, `.headers` and `.url` on raw and streaming responses
- the `request` and `response` arguments received by event hooks on your `http_client`

Code that reads attributes from these objects keeps working as written. The edits are limited to `isinstance` checks and annotations naming classes such as `httpx.Response` or `httpx.Request`, which become `httpx2.Response` and `httpx2.Request`.